**Q: No warning badge on my lite report, so the run must be complete and safe to send around, right?**

Not necessarily, because the lite report never shows that badge. The two builders in the claude-api skill's `/claude-api hillclimb` workflow treat an unfinished round differently. The full viewer, `build-report.mjs`, marks the variant as a partial `N/M cases` run. The lite builder, `build-report-lite.mjs`, adds no marker, and the only clue is a case count lower than it should be.

Compare the newest variant's case count with the size of your eval before you share anything. If it falls short, let the runner exit and rebuild. A partial report shouldn't be published from either builder, badged or not.